# How to Play a Video File as Your Camera with the Zoom Windows Meeting SDK

These steps follow the send-raw-data example in the Zoom plugin of the anthropics/knowledge-work-plugins repository.

**1. Declare the class.** Include `<rawdata/rawdata_video_source_helper_interface.h>` and derive a C++ class from IZoomSDKVideoSource, the virtual camera interface. Override five callbacks: onInitialize, onPropertyChange, onStartSend, onStopSend and onUninitialized.

**2. Keep the sender.** The SDK gives you an IZoomSDKVideoSender, the object that accepts frames, as the first argument of onInitialize. Store it for later use, and clear it in onUninitialized.

```cpp
void onInitialize(IZoomSDKVideoSender* sender, 
                  IList<VideoSourceCapability>* support_cap_list, 
                  VideoSourceCapability& suggest_cap) override {
    video_sender_ = sender;
}

void onUninitialized() override {
    video_sender_ = nullptr;
}
```

**3. Read, convert and send frames.** Open the file with OpenCV's `cv::VideoCapture`. When a read fails, rewind to frame 0 so that the video loops. Convert each BGR frame to YUV420 (I420), send it, compare the returned SDKError with SDKERR_SUCCESS, and sleep 33 ms to hold 30 fps.

```cpp
cv::VideoCapture cap(video_source_);
while (running_ && video_sender_) {
    cv::Mat frame;
    if (!cap.read(frame)) {
        cap.set(cv::CAP_PROP_POS_FRAMES, 0);  // Loop video
        continue;
    }
    cv::Mat yuv;
    cv::cvtColor(frame, yuv, cv::COLOR_BGR2YUV_I420);
    char* buffer = (char*)yuv.data;
    int width = frame.cols;
    int height = frame.rows;
    int frameLen = yuv.total() * yuv.elemSize();
    SDKError err = video_sender_->sendVideoFrame(buffer, width, height, frameLen, 0);
    if (err != SDKERR_SUCCESS) {
        std::cerr << "sendVideoFrame failed: " << err << std::endl;
    }
    std::this_thread::sleep_for(std::chrono::milliseconds(33));
}
```

**4. Register and join.** Call `GetRawdataVideoSourceHelper()` to get an IZoomSDKVideoSourceHelper, hand your object to `setExternalVideoSource(videoSource)`, and then call `meetingService->Join(joinParam)`. Your file now serves as the meeting "camera".